"File not found at `/routes.yaml`" is what a bike courier startup keeps seeing from its dispatch planning agent. The engineer attached the file with `/routes.yaml` as its location and wrote that same location into the prompt.

The mismatch comes from how Claude Managed Agents (beta, header `managed-agents-2026-04-01`) interprets `mount_path`, the field that sets where an uploaded file appears in the session's sandbox. Its value is rooted under the uploads directory, `/mnt/session/uploads/`, rather than at the top of the sandbox's filesystem. A `mount_path` of `/data.csv`, for instance, puts the file at `/mnt/session/uploads/data.csv`.

The resource entry in the Python SDK can stay as it is:

```python
{"type": "file", "file_id": "file_abc123", "mount_path": "/routes.yaml"}
```

Only the prompt needs fixing. It should send the agent to `/mnt/session/uploads/routes.yaml`, which is the uploads directory followed by the value the engineer supplied.